**Giving claude.ai/code sessions a bundle's access**

For cloud sessions beyond Claude Tag's Slack sessions, such as Claude Code sessions started at claude.ai/code, to use a Claude Tag bundle's connectors and allowed domains, the bundle has to apply to them. The setting that does this is broad. It covers cloud sessions in Anthropic-hosted environments too, and it leaves no way to restrict the bundle to one self-hosted environment's sessions, which matters if you run the self-hosted Agent Proxy (public beta). That setting is the **Everywhere** switch, found under the bundle's **Where it applies** in **Organization settings > Claude Tag**.